Working from memory, a developer on a fleet-maintenance planner types a URL to follow one subagent of a Claude Managed Agents session. She copies the ending that works for the whole session, attaches it to the thread's ID, and gets a 404.

The two levels use different endings:

```
GET /v1/sessions/{id}/events/stream            session level
GET /v1/sessions/{sid}/threads/{tid}/stream    one thread
```

`/events/stream` exists only for the session. A thread streams from `/threads/{tid}/stream`, and `/threads/{tid}/events/stream`, the path she typed, doesn't exist. Removing `/events` fixes her request.

If the 404 persists, the path isn't the only suspect. A wrong session or thread ID gives the same status, and `GET /v1/sessions/{sid}/threads` lists the session's threads for comparison. So does a request without the managed-agents beta header, because thread endpoints are beta-gated.